To let Claude Duet pay for purchases you approve, begin at your avatar in Claude Duet. From there, the option to connect payments leads to Shop Pay, which is Shopify's wallet, and mobile users can also pick it from the recommended connectors list. The setup ends with signing in to the Shop Pay account and approving access. These steps apply to US users on Pro and Max plans, where Claude Duet is in research preview.